**Q: I administer Claude Code for our team. Is there a way to stop the CLI from starting until it has pulled down the latest remote managed settings?**

Yes. Claude Code 2.1.92 added a policy setting named `forceRemoteSettingsRefresh` for this. When it is set, the CLI blocks startup until the remote managed settings have been freshly fetched. If that fetch fails, Claude Code exits rather than carrying on. The changelog calls this behavior "fail-closed": a failed fetch ends the launch instead of letting the session open. Plan for both effects before you turn it on, because startup waits on the fetch and any user whose fetch fails will see the CLI exit.